**Benchmarking two model families on puzzles**

A developer at an escape-room company wants to test which Fable or Mythos model best checks puzzles for logical holes. The job depends on steps, so each candidate must be able to work through the problem before replying. He needs exact IDs for his test script on the Claude API.

That capability is thinking, the work Claude does before it answers, configured with the `thinking` field. Three Fable models support it:

- `claude-fable-5-2`
- `claude-fable-5-1`
- `claude-fable-5`

Four Mythos models support it:

- `claude-mythos-5-2`
- `claude-mythos-5-1`
- `claude-mythos-5`
- `claude-mythos-preview`

All seven can go into the script. What a model does with each `thinking` value and its display default are set per model, so the results should record the settings used for every ID.